**Archiving, viewing, federating: which permission applies**

Archiving an MCP tunnel, creating one, rotating its token or managing its certificates in the Claude Console calls for the organization's admin role. Looking at the tunnel list and details without editing is what the developer role permits. During creation, a user whose role cannot manage federation rules sees a notice and continues with manually supplied credentials, following otherwise unchanged steps. A user whose role can manage them gets an extra control, initially off, labeled **Set up programmatic access**. MCP tunnels are a research preview on Claude Platform.